Claude's Settings page opens differently in the desktop app and in the browser. In Claude Desktop, press `Ctrl+Comma`, or click the top-left menu icon, hover over "File" and select "Settings". In the browser, press `⌘⇧,` on macOS, or click the profile icon and select "Settings" from the menu. The page's sidebar includes "Connectors", used for adding remote MCP (Model Context Protocol) servers.